# Claude for Microsoft 365

Claude for Microsoft 365 places Claude in a sidebar in four applications: Excel, PowerPoint, Word and Outlook. Its strengths are editing in place and carrying context across documents.

In Excel, the user analyzes, understands and modifies a spreadsheet by conversing with Claude. Claude for Excel explains how formulas and calculation flows run across the sheets of a multi-tab workbook, and it updates assumptions while formula dependencies stay intact. It follows errors such as #REF!, #VALUE! or circular references back to their origin and suggests fixes. It also creates spreadsheets, fills templates with proper formula structure, and builds pivot tables and charts.

Claude for PowerPoint drafts, edits and restructures presentations while leaving the existing template and brand styling intact. An outline, document or set of notes can become a first-draft deck. Claude can tighten slide copy, add speaker notes, reorder sections, split dense slides, merge overlapping ones, make formatting consistent throughout, and suggest a layout or chart type for a slide.

Claude for Word operates on the document that is open. It turns an outline or rough notes into a first draft in the team's template, revises sections, and helps work through reviewer comments and tracked changes in place. Because it can draw on connected sources, claims in the text can be traced to where they came from.

Claude for Outlook sits beside the inbox. It helps triage mail, drafts replies informed by related threads and the user's calendar, and reduces a long email chain to a clear summary or a set of next steps.